**Gateway deployment, Office agents, custom OTEL collector. No email on any span. How do I tell who ran what?**

Join the traces against your own identity provider's session logs. Office agent spans from direct provider deployments (Amazon Bedrock, Google Vertex AI or a gateway) carry no user identity, because those deployments have no Claude.ai account context. Two attributes on the root `agent.query` span give you something to match on: `session.id`, an opaque session identifier, and `document.url`, the URL of the Office document that was open. Correlate those two values with the session records in your identity provider to attribute each turn to a person. Attributes such as `user.email` appear only when the user signs in with a Claude account.